"Giving Claude a zoom tool for reading fine image detail" is a November 2025 Claude Cookbook recipe by Nadine Yasser and Brad Abrams. The zoom tool it builds does two things: it crops a region of an image and it magnifies that region. This supports detailed analysis of charts, documents, and diagrams. The recipe is tagged Multimodal and Tools.